The default rule in the Small Business plugin's `document-format.md`, published by Anthropic, reads: no stored preference, or "whichever fits the moment," leads to an HTML artifact. The file treats "whichever fits the moment" exactly as if no preference existed. In either case, every skill the file governs renders the document as a house-style HTML artifact and nothing else. The one qualification is that a specific downstream mechanism may require a real file, and that file is then produced regardless.